The founder of a small architecture studio suspects his deal list has drifted from reality and wants to know what a tidy-up would examine. The `crm-autopilot` skill in Anthropic's small-business plugin reads these fields on each Salesforce Opportunity.

`Name` is shown to him and fuzzy-matched against the email subject or meeting title. `StageName` is read-only during cleanup: discrepancies are flagged and never changed. `Amount` is flagged if a recent email or meeting implies a change. `CloseDate` is flagged when it lies in the past on an opportunity that is still open. `NextStep` is read, with updates proposed during cleanup. The deal's owner, `OwnerId` resolved to `Owner.Name`, is displayed and never changed. `IsClosed` serves as the filter for the open pipeline.